A product manager prefers to stay in his code editor. His company's documentation pages are markdown files in a repository that syncs with GitBook, and today he needs to tidy the formatting on one page and draft another.

The write-docs skill, part of the GitBook plugin in the Claude Marketplace, is aimed at this kind of work. Its listing says it writes, authors, edits and formats GitBook documentation pages, and it names where: Git-synced repos, IDEs, or any text editor. The listing also says to use it whenever a task involves creating or editing a GitBook markdown page.

Both of the manager's jobs fit that description. Reformatting the existing file is editing a GitBook markdown page, and drafting the new one is creating a page, so write-docs covers each of them in his synced repository.